On the harder BrowseComp set and on DeepWideSearch, both measured on earlier Claude models, one model working alone at reduced effort beat that same model delegating to lower-cost workers. The result held in every case Anthropic measured where the work was one dependent chain, or fit inside a single context without a long cost tail. External researchers working independently have reported a matching pattern. For such tasks, lowering effort is the better-supported move than adopting the orchestrator strategy.